# Worked example: predicting the next `staggered` release of Claude Desktop

An IT team runs Claude Desktop in a third-party (3P) deployment with `releaseChannel` set to `staggered`, the slower channel, and wants to tell users what is coming before it arrives.

**The pattern.** Anthropic aims to move `staggered` every Thursday. The release it picks is the newest one on `stable`, the default channel, that has been out for at least a week. In most weeks that is the release the changelog dates to the previous Thursday, which gives the team about a week of notice.

**Applying it.** Version v19.9903.0 and its fix, v19.9903.1, both came out on a Thursday. On the following Thursday, Anthropic moved `staggered` to v19.9903.1. Whenever Anthropic has fixed something in the chosen release since it came out, `staggered` gets the fixed version, and only the last part of the version number is different. A team announcing that release would therefore describe the v19.9903 line and leave room for the final number to change.

**What users should expect.** Devices on `staggered` typically run 7-14 days behind `stable`, because a tested `stable` release is usually promoted once a week. Features and fixes reach them later, and that includes security fixes, although urgent fixes may be released sooner.

**Limits of the forecast.** The Thursday pattern is a guide. Anthropic may pick another day or another release, for example because of a critical security fix. The team subscribes to the changelog's RSS feed so that it hears about each release when it comes out.